**Q: Is the local copy of a resumed SSH session a one-time snapshot? And does it stay inside Bedrock?**

No on both counts. After Claude Desktop (6.28899.6 or later, on Amazon Bedrock) resumes a Claude Code session saved on a Linux or macOS SSH host with `/resume`, the copy on the device follows the host's file. If someone later continues that conversation in a terminal, what they add reaches the device too, unchecked.

The copy is also readable by other Claude Code sessions on the device, whether they run in Claude Desktop or in a terminal. They read it under whatever provider or sign-in they use, so the conversation can leave Amazon Bedrock that way.